**Is it true that AI wrote every line of etoro Edge? And what is Edge, exactly?**

By etoro's account, yes. etoro says AI wrote 100% of Edge's code, with engineers overseeing every change. Edge is etoro's pro-grade desktop platform for active traders, a customisable workspace that brings market monitoring, research, trading, and portfolio management together. Anthropic's case study on etoro's work with Claude reports both halves of the claim together: all of the code came from AI, and each change had engineer oversight. etoro also says that a platform like Edge would once have taken more than a year to build.